Claude Models on Google Cloud comes in two offerings that treat inference location differently. The Anthropic managed offering accepts the `inference_geo` request parameter, on Claude 4.6 and later models. The Google managed offering does not use it: there, as on Amazon Bedrock, the inference region is determined by the endpoint URL or inference profile, so `inference_geo` is not applicable.